**Q: I created a customer record with `POST /v1/user_profiles` and sent only a country. The response came back with six other fields set to null. Did Anthropic fail to look them up?**

Nothing failed, because Anthropic looks nothing up here. In the `UserProfile` object that the Claude API's Create User Profile endpoint returns, `external_user_details` describes the entity as your platform states it, and Anthropic does not verify those details. All seven fields are always present, and each stays `null` until your platform supplies a value:

```json
"external_user_details": {
  "account_status": null,
  "country": "US",
  "email_hash": null,
  "entity_type": null,
  "name_hash": null,
  "onboarded_at": null,
  "reference_id": null
}
```

The exception is the legacy `user-profiles-2026-03-24` and `user-profiles-2026-08-18` beta headers, under which the whole object is absent.